When contributors in a Model Context Protocol (MCP) group disagree about a technical or design question inside the group's scope, the group handles it first, through the decision steps in a working group or through rough consensus sought by the Facilitator in an interest group. Other conflicts skip that stage. An argument over whether the charter covers a topic, whether the group has authority to decide, a clash between groups, a behavioral or Code of Conduct concern, or a dispute over membership or participation should go by direct escalation to Core Maintainers.